An application sends a Messages request to `claude-opus-5-6`, a safety classifier refuses it, and a second model then handles it. The application's code never sees two separate replies and never issues a second call, because the Claude API collects the outcome into one response no matter how many models it tried. A refusal in an excluded category is returned as that lone response, with no more models attempted. The feature behind this behavior is server-side fallback, a beta on the Claude API that applies only to requests carrying the `fallbacks` field.